An internal wiki at a stationery wholesaler has a page for every dependency, with two fields to fill in: release stage and governing terms. The developer of its reorder assistant has reached the entry for keeping Claude workspace data in the company's own bucket and has left both blank.

That capability is customer-owned storage, and it belongs to Enterprise Frontier Safeguards (EFS). For release stage, the entry is beta, because EFS is in beta.

For governing terms, EFS is available under the customer's agreement with Anthropic. Examples of such terms are the Internal use only terms, the Commercial Terms of Service (https://www.anthropic.com/legal/commercial-terms), and the Service Specific Terms (https://www.anthropic.com/legal/service-specific-terms). Since these are examples, she should check the wholesaler's own agreement with Anthropic before filling in the second field.